**Q: A code reviewer blocked my PR, saying that choosing `model` per request will invalidate the prefix for our replayed thinking. Are they right?**

No. In preserved thinking on the Claude API, the prefix check verifies that the conversation before a replayed `thinking` block is unchanged. The request's `model` field sits outside the conversation record, so sending a new value there is not an edit, and a model switch alone never fails the prefix check.

Your reviewer does have a related point worth raising. Replayed blocks also go through the model check, which asks whether the new model reads blocks from the model that produced them. As of 2026-09-03, a block that it can't read is dropped and the request still succeeds, so that turn runs without the reasoning.